Anthropic's client SDKs support Amazon Bedrock, so they are one way to call Claude there. Using an AWS SDK directly is the other way, for example `boto3` in Python:

```bash
pip install "boto3>=1.28.59"
```

Either route assumes an AWS account with programmatic access already configured. A call made through Bedrock differs slightly from a call made straight to the Claude API.